After clearing a rejected request by deleting a surplus tool answer, the developer of a lab-instrument assistant notices a gap: the deleted answer held the last calibration readings, and the scientist still wants them discussed.

Several fixes for async tool errors on the Claude Messages API involve dropping a `tool_result` or removing blocks from it. Examples are `was sent after the call ended`, `cannot be mixed with other content`, and ``unexpected `tool_use_id` found in `tool_result` blocks``. In each case, Claude doesn't receive what was removed.

The way to deliver that output is a later tool call. The developer can offer a tool that reports the work's status and return the calibration readings as the result when Claude calls it. The original call can't be reused once it has ended, since a call accepts no more results after its final result.